A platform engineer at a logistics company manages all of her team's cloud resources declaratively. She wants to run Claude apps gateway on AWS with Amazon Bedrock as the upstream, but she would rather not provision it with a shell script.

The anthropics/claude-code GitHub repository has what she needs in `examples/gateway/aws/terraform`. The AWS example's `setup.sh` scripts the deployment walkthrough end to end through the `aws` CLI, and this Terraform module is its equivalent. It lets end-users provision and manage the gateway on ECS Fargate with `terraform apply`.

She should treat it as a starting point. The files of the AWS example, this module among them, are provided as a working example rather than a supported production deployment, and they are meant to be adapted to her own environment.